A failed page fetch lowers the precision of a Claude API savings estimate: a ceiling that needs a per-model figure stays a relative bucket, with no specific number. Normally an analyst takes the workload's measured or estimated spend components and applies Anthropic's measured expectations to them to size each cost lever. The per-model figures in those expectations must be read from a fetched copy of Anthropic's Cost Optimization page.